A design agency invites freelancers into some of its Slack channels as guests. Ravi, the studio's systems administrator, wants to narrow what Claude does in those channels during a project and undo the change afterward.

Claude Tag, which runs Claude in Slack, has a setting named **How should Claude work in channels with guests**, chosen per scope (the level a setting applies to, such as a channel). The agency is on the Enterprise plan, and Ravi's custom role includes the **Claude Tag Admin** permission, so he can administer Claude Tag without being an Owner.

That permission lets him set a scope to **Restrict** or **Channel only**. It doesn't let him choose **Full access** or set the scope back to **Inherit**; both stay with Owners. If the scope was on **Inherit** or **Full access** before the project, Ravi needs an Owner to restore it.